A suspension under Enterprise Frontier Safeguards (beta) is Anthropic's way of limiting further harm while you investigate. To ask for access back, contact your Anthropic account team. If the related Safety Case is still open, respond to it as well. One restriction affects how you work during this period: while your whole organization is suspended, the Safety Cases API refuses your key.